The `effort` field sets the effort level of an agent in Claude Managed Agents, a beta feature that uses the `managed-agents-2026-04-01` beta header. An agent is a reusable, versioned configuration, and `effort` lives inside its `model` value, so `model` has to be passed as an object instead of a plain ID string. Accepted level strings are `low`, `medium`, `high`, `xhigh`, and `max`. The field also takes an object form such as `{"type": "high"}`.

```json
{"id": "claude-opus-5-6", "effort": "high"}
```